**`slab/` and `safeguards-data/slab/` start the waiting period**

`slab/` and `safeguards-data/slab/` are the bucket locations to watch after you select storage for an Enterprise Frontier Safeguards workspace (beta, Claude Platform). Send only test requests with no sensitive data until 10 minutes after the first new object arrives under either one. Before the selection takes effect, Sealed Safety Data (encrypted prompts, responses, and model reasoning) might go to Anthropic-managed storage, even from a new workspace. The exception is an existing workspace on **Legacy ZDR** (Zero Data Retention) that gets its first bucket: Anthropic retains no more of its data in that period than on Legacy ZDR.